Direct query mode of the policy-monitor skill, part of the ai-governance-legal plugin in Anthropic's claude-for-legal repository, takes a description of a proposed AI practice and tells Claude to diff it against the current policy. The comparison covers six points: use case coverage, automation level, affected parties, disclosure, vendor data use and oversight. The output states what is covered, missing or conflicting. It also supplies suggested language for each gap, a use case registry entry if one is needed, and a timing recommendation.